**Q: Rivet SDK is a server-side Node.js thing for Zoom, yes?**

That matches how the Zoom plugin describes it. According to the `zoom-general` skill in the partner-built Zoom plugin (Anthropic's knowledge-work-plugins repository), "Rivet SDK is a Node.js framework that bundles Zoom auth handling, webhook receivers, and typed API wrappers."

The skill's "Choose Your Path" table sends server-side integrations built with Rivet, covering auth, webhooks and APIs, to the `rivet-sdk` skill. Rivet is optional: `zoom-general` presents it as a route to faster scaffolding and names a direct OAuth + REST implementation without Rivet as the alternative.